**Q: The same test prompt for my Agent Skill passes on some runs and fails on others, and I haven't changed anything. I assumed it's just random noise I have to live with. Is it?**

Randomness is only one of two explanations. Inconsistent results across runs appear as a high `stddev` (standard deviation) in the benchmark statistics, a figure that is only meaningful when you run each eval multiple times. The eval may be flaky, meaning sensitive to model randomness. It is also possible that your Agent Skill's instructions are ambiguous enough for the model to interpret them differently on each run. You can act on that second cause by tightening the instructions: add examples or more specific guidance to reduce the ambiguity.